**I just installed KoalaFix from the Claude marketplace and I'm new to plugins. Do I need the `koalafix` skill to get signed in?**

No, connecting is the job of the other skill in the KoalaFix plugin, which is called `start`. According to the plugin's listing on claude.com, `start` connects KoalaFix and shows what it does, in about a minute. It is meant for cases like yours, where a user has just added or installed KoalaFix. It also applies when a user asks how to start, set up, connect or sign in to KoalaFix. The `koalafix` skill serves a separate purpose as the team's shared memory of facts, decisions, conventions and who is working on what.